**Q: Which partners are involved with Anthropic's commerce agent blueprints?**

A: Anthropic named Accenture, Mastercard and Visa as examples of its solutions and ecosystem partners for the commerce agent blueprints, which provide reference shopping and merchant agents built on Claude. According to Anthropic's launch announcement, these partners are working with it to enable clients and merchant communities to use the blueprints. Working with a partner is offered as an option: a company can also deploy the code where it already builds with Claude, such as the Claude API or Amazon Bedrock.